Marisol runs a two-location bakery and decides her advertising budget partly on monthly advice from an AI assistant. She worries about the answer that sounds reasonable and turns out to be wrong after the money is spent.

Anthropic's small-business plugin, in the GitHub repository anthropics/knowledge-work-plugins, addresses this in its growth-pulse skill. The skill has a reference file, `small-business/skills/growth-pulse/reference/gotchas.md`, that lists failure modes producing confidently wrong growth advice. Its stated reason: "Owners move real budget off this pulse, so a plausible-sounding mistake here costs money." The pulse is the skill's growth report.

Each entry explains why the mistake matters and contrasts a bad response with a good one. Entries include recommending more spend on a saturating channel, reporting CRM deal value as revenue, inventing attribution and burying the funnel drop-off. The plugin's README adds that its outputs should be reviewed before use.